**Why do my findings have no verdict or outcome?**

*I expected every `ReportFindings` entry in my TypeScript Agent SDK app to include `verdict` and `outcome`, but both are often undefined. Is that a bug?*

No, both fields are optional and appear only under specific conditions. In `ReportFindings`, the tool that gives Claude Code a structured list of code-review findings (v2.1.196 or later), they're typed like this:

```typescript
verdict?: "CONFIRMED" | "PLAUSIBLE";
outcome?: "fixed" | "skipped" | "no_change_needed";
```

A `verdict` is set when a verify pass ran. Inline-only reviews don't include it.

An `outcome` is set only when findings are re-reported after fixes have been applied, so a report made before any fixes won't have one. When comparing values, match the case exactly: the verdicts are uppercase and the outcomes are lowercase.